**Q: New to this. Where do the files go in a Next.js App Router project that uses the Zoom Video SDK, and where do my keys live?**

The Zoom plugin, a partner-built Claude plugin in Anthropic's knowledge-work-plugins repository, gives this layout in its framework reference:

```
app/
├── api/
│   └── signature/
│       └── route.ts      # Server-side JWT generation
├── video/
│   └── page.tsx          # Video call component
├── layout.tsx
└── page.tsx

.env.local
├── ZOOM_SDK_KEY="your-key"
└── ZOOM_SDK_SECRET="your-secret"
```

The file `app/api/signature/route.ts` runs on the server and produces the JWT (JSON Web Token) that the client uses to join a session. The video call component goes in `app/video/page.tsx`. Your two credentials, `ZOOM_SDK_KEY` and `ZOOM_SDK_SECRET`, are kept in `.env.local`, and the signature route reads them through `process.env`.